A platform engineer at a logistics company is linking an AWS role so that Claude can reach company systems. She fills in the form, submits it, and gets only "Couldn't connect the role. Try again."

That message comes from Claude Tag's **Federated agent access** page, where an organization Owner or an admin with full Claude Tag management permission connects gateways, AWS roles, Google Cloud identities and authorization servers. It means the request failed for a reason the dialog doesn't name, most often a temporary one. The same is true of these messages:

- "Couldn't connect the gateway. Try again."
- "Couldn't add the gateway to the bundle."
- "Couldn't connect the identity. Try again."
- "Couldn't register the authorization server. Try again."
- "Couldn't connect the authorization server. Try again."

She should try once more. If the message persists, the next step is to contact her organization's Anthropic account team.